`ANDROID_HOME` and `ANDROID_SDK_ROOT` are the two Android environment variables that the Zoom plugin's setup guide says to export or set for shell-driven runs of a Zoom Video SDK React Native app. The guide also wants `PATH` to include `platform-tools`. All three are put in place before running `react-native run-android`. The Zoom plugin is partner-built and is part of Anthropic's knowledge-work-plugins GitHub repository.